`~/.claude/` and `~/.claude.json` hold Claude Code's setup, such as skills, plugins, hooks, permission rules, trusted folders, and MCP servers. Three clients share this setup: **Code** in Claude Desktop on third-party (3P), **Code** in standard Claude Desktop (where users sign in to claude.ai), and Claude Code in the terminal. Sign-ins to MCP servers that a user makes in **Code** go into Claude Code's own credential store, and the same three clients share that store as well.